The value `"standard"` occurs in two different dimensions of the Claude API's legacy Messages usage report, `GET /v1/organizations/usage_report/messages`. Alongside `"fast"`, it is a speed, reported in the `speed` field and filtered with `speeds[]`. Alongside `"batch"`, `"flex"`, `"flex_discount"`, `"priority"` and `"priority_on_demand"`, it is a service tier, reported in the `service_tier` field and filtered with `service_tiers[]`. Neither field is populated when the report is not grouped by it.

```bash
curl -G https://api.anthropic.com/v1/organizations/usage_report/messages \
    -H 'anthropic-version: 2026-10-21' \
    -H "Authorization: Bearer $ANTHROPIC_API_KEY" \
    -d 'starting_at=2025-08-01T00:00:00Z' \
    -d 'speeds[]=fast'
```